**Decision guide: does the AWS Data Analytics plugin name your data system?**

The AWS Data Analytics plugin appears in the Claude plugin marketplace, where its listing sums it up as offering data lake, analytics and ETL (extract, transform, load) workflows built around S3 Tables, AWS Glue and Athena. A team weighing the plugin can check its own systems against what that listing claims, using three questions.

*Is the data in a JDBC database?* JDBC databases are those reached through the Java Database Connectivity interface. The listing says the plugin covers ingestion, meaning bringing data in, from this group, and it names five members: Oracle, SQL Server, PostgreSQL, MySQL and RDS.

*Is the data in one of the separately named systems?* Outside the JDBC group, the listing gives four more origins for ingestion. They are Amazon Redshift, Snowflake, BigQuery and DynamoDB. Counting both groups, nine origins are named.

*Is the job about tables or the catalog?* Ingestion is only part of the stated coverage. According to the listing, the plugin also handles managed Iceberg tables on S3 Tables, along with inventory and asset discovery in the AWS Glue Data Catalog.

As an example, a team with one PostgreSQL database and one Snowflake account would find both on the listing: PostgreSQL among the JDBC databases and Snowflake among the four named separately. The plugin's page is at claude.com/marketplace/plugins/aws-data-analytics.